Reaching a limit you configured, such as `max_turns` or `max_budget_usd`, produces an `error_*` subtype (for example `"error_max_turns"`) in the Python Agent SDK (`claude-agent-sdk`). A failed final request looks different: the subtype says `"success"`, and `terminal_reason` names the cause, such as `"api_error"`. Both appear on `ResultError`, which requires SDK 0.2.140 or later. Rule out a refusal first.

```python
def describe(e: ResultError) -> str:
    if e.data.get("stop_reason") == "refusal":
        return "declined"
    if e.terminal_reason == "api_error":
        return "final request failed"
    return f"subtype: {e.subtype}"
```